401 Unauthorized is the Claude Compliance API's response to a key of an accepted type that fails to authenticate. The accepted types are the Compliance Access Key (`sk-ant-api01-...`) and the Console Admin API key (`sk-ant-admin01-...`), and the rule holds on every endpoint. A 401 means the key is not recognized, has been deactivated, or has expired, so re-enable or replace it before resending. By contrast, most endpoints return the bare 404 `Not found` when the key is absent or of another type.